**How to set effort in the Messages API and in Managed Agents**

Effort is the Claude Platform parameter that trades response thoroughness against token use. Where you put it depends on the product.

**Messages API.** Place the level in `output_config.effort` on the request. This Python SDK call runs Claude Opus 5.6 at `medium`:

```python
client = anthropic.Anthropic()

response = client.messages.create(
    model="claude-opus-5-6",
    max_tokens=4096,
    messages=[
        {
            "role": "user",
            "content": "Analyze the trade-offs between microservices and monolithic architectures",
        }
    ],
    output_config={"effort": "medium"},
)

for block in response.content:
    if block.type == "text":
        print(block.text)
```

Leave `output_config.effort` out and the model's default level is used. Four models default to `medium`: Claude Opus 5.6, Claude Opus 5.5, Claude Sonnet 5.6 and Claude Haiku 5.5. All remaining models with effort support default to `high`. Passing a model's default explicitly behaves exactly like omitting it, so the request above acts the same with or without its `output_config` line.

**Managed Agents.** Claude Managed Agents uses a different location. Put `effort` on the agent's model object, or supply it in a session's model override. An unset value again falls back to a default level, but for some models that default is not the one the Messages API uses. When moving a workload between the two products, write the level out so that it does not depend on either default.

**Platforms.** Effort has stable status on the Claude API, Amazon Bedrock (bedrock-runtime included), Claude Platform on AWS, Microsoft Foundry, and Claude Models on Google Cloud in both the Anthropic managed and Google managed forms. The feature is ZDR eligible, and restrictions apply to Covered Models.